**Q: I'm writing a CRUD wrapper around skills with the Anthropic TypeScript SDK's beta client. What do I map "update" to?**

`client.beta.skills` has no update method to map it to. The beta resource offers four methods.

`create` sends POST /v1/skills and `retrieve` sends GET /v1/skills/{skill_id}, and both return a `BetaSkill`. `list` sends GET /v1/skills and returns a `BetaSkillsPageCursor`. `delete` sends DELETE /v1/skills/{skill_id} and returns a `BetaDeletedSkill`. A skill's versions are managed separately, through `client.beta.skills.versions`, which has its own `create` method that takes a skill ID.

```ts
client.beta.skills.create({ ...params });
client.beta.skills.retrieve(skillID, { ...params });
client.beta.skills.list({ ...params });
client.beta.skills.delete(skillID, { ...params });
```